A validation message that starts with "This is a macOS or Windows system file" means the Claude plugin directory's developer portal found operating system files in the plugin folder (the one holding `.claude-plugin/plugin.json`), and submission is blocked. If the same problem turns up once the plugin has been submitted, it is reported as **Files in the repository the scanner won’t accept**. The entries to delete are `Thumbs.db`, `desktop.ini`, `.DS_Store`, and `__MACOSX`.